The built-in fetch tool of Claude Tag (Claude in Slack) is the first thing to rule out when a host has a domain entry and Claude still reports it blocked. A domain entry is a hostname allowed in a bundle for requests that go through Agent Proxy. In an Anthropic-hosted environment, pages the fetch tool opens follow the network access setting of the channel's environment instead. Ask Claude in the thread how it tried to reach the host before checking anything else.